**Troubleshooting Claude Code self-hosted environments**

These entries apply to self-hosted environments, the public beta on Team and Enterprise plans that runs Claude Code cloud sessions on runners (session-executing programs) inside your own network.

**Symptom: ultrareview won't start.**
Check the **Allow self-hosted environments** setting on the **Cloud environments** admin page. Claude Code refuses to start ultrareview for as long as that setting is on.

**Symptom: Code Review or Claude Security work never reaches our runners.**
Neither surface routes to self-hosted environments yet, and support for both follows separately. Sessions that can run there include those started from claude.ai/code, the mobile and desktop apps, cloud scheduled tasks, and the terminal with `claude --cloud` or an `--environment` dispatch.

**Symptom: a Claude Tag session runs on our hosts, but Claude can't use Claude Tag bundles.**
Claude Tag sessions are allowed in self-hosted environments. Bundles, however, are usable in those sessions only through a self-hosted Agent Proxy, a proxy in your network that adds saved credentials to sessions' requests. The proxy is in public beta and sends request details to Anthropic.

**Symptom: organization policies set in claude.ai have no effect on some sessions.**
Find out where the runner sends its model requests. Sessions use the Anthropic API by default, but a runner may be configured for Amazon Bedrock or Google Cloud's Agent Platform. On a runner set up that way, neither server-managed settings nor organization policies from claude.ai reach sessions. Session content still goes to Anthropic with either inference route.

**Symptom: the feature isn't active at all.**
It is off by default. An Owner has to turn on **Allow self-hosted environments**, and cloud sessions must be enabled for the organization.